What past clients said about an agency, how it is rated, what it charges, which services it offers, and where it is located are the details that a Claude user can look up on a single provider profile. The claim that every profile carries client reviews, verified ratings, pricing, services offered, and location comes from Clutch, in the Clutch.co listing in the Claude marketplace.